The fictional test fixture INC-2001 in Anthropic's On-Call Kit (anthropics/oncall-kit) models a triage sequence for continuous integration (CI). The responder, Priya Shah, first guesses runner capacity and drops the idea because `runner.available` is flat. She then scopes the failure rate by pipeline for 6 hours against the previous day:

```
sum(ci.test.failures) by (pipeline)
```

Next come a timeline check of the releases feed and merges to `ci/` paths in the last 2 hours, and a reading of one full failure log. Root cause, revert and resolution follow, with metrics back at baseline at the +34m mark.